The Granola plugin for Claude supports questions that span many meetings. Its Claude Marketplace listing states: "Ask questions across your meetings and Claude finds the answer, citing the meetings it came from." A user therefore gets both the answer and a pointer to the meetings behind it. Granola is an AI notepad for meetings, and Claude draws only on notes that the user can already access there.